A senior estimator reviews two part models on the same morning. One is wrong enough that she rejects it. The other is sound, though two of its reference faces were inferred because the drawing never identified them. Her trainee asks what happens to each.

In the claude-for-manufacturing plugin's geometry estimate contract, the rejected model gets `approval.status` of `declined`. The `quote-build` skill then blocks rung 3 of its hours ladder, the hours derived from the model, for that line and runs the ladder without it.

The second model has datums like this one:

```yaml
- { label: B, feature: "long side face", basis: inferred, source_ref: "drawing p1, KC-2 frame; feature not identified" }
```

A datum whose `basis` is `inferred` proceeds once `approval.status` is `confirmed`, because the estimator ruled on it at Gate 3, her review of the estimate.